**Why human review and External Storage cannot be combined**

Anthropic's human review is not offered for data held in a customer's own storage. For that reason, the beta Workspaces API on the Claude platform rejects a request whose result would be a Workspace with `inference_data_privacy.human_review` enabled while `inference_data_privacy.safeguards_storage` is External Storage. The rejection has HTTP status 400, and its `error_code` is `"human_review_on_with_external_storage"`.